**Callbacks that are queued but never arrive**

When a Windows application built on the Zoom Windows SDK waits for a callback that never comes, the callback may be sitting in a queue. Delivery depends on the application processing its Windows messages, because the SDK hands callbacks over through the Windows message pump. This explanation comes from the file `windows-message-loop.md`, a troubleshooting guide in the Meeting SDK skill of the partner-built Zoom plugin, which lives in Anthropic's knowledge-work-plugins repository on GitHub.